A furniture retailer generates product descriptions overnight in large groups of Claude requests. One night the on-call developer spots a job built from the wrong catalog. He can see it in the list of jobs, but his attempt to stop it returns HTTP 403.

These jobs are message batches on Claude Models on Google Cloud (Anthropic managed), and he holds `roles/claude.viewer`. That IAM role includes `messageBatches.list`, which authorizes `GET /v1/messages/batches`; the User and Admin roles hold it as well. Three batch permissions belong only to `roles/claude.user` and `roles/claude.admin`:

- `messageBatches.create` for `POST /v1/messages/batches`
- `messageBatches.cancel` for `POST /v1/messages/batches/{message_batch_id}/cancel`
- `messageBatches.delete` for `DELETE /v1/messages/batches/{message_batch_id}`

Stopping the job calls for `messageBatches.cancel`. With `roles/claude.user` granted on the Google Cloud project, he could cancel the bad batch, delete it and submit a corrected one.